**`request_counts` as returned by the retrieval endpoint**

`request_counts` appears on the Message Batch that `messages/batches/retrieve` returns in the Claude Message Batches API. It counts the requests that are still processing, plus the requests under each of the four result types: `succeeded`, `errored`, `canceled` and `expired`. A newly created batch of two requests looks like this:

```json
"request_counts": {
  "processing": 2,
  "succeeded": 0,
  "errored": 0,
  "canceled": 0,
  "expired": 0
}
```